Learners at a driving school text an assistant to see when an instructor is free and to reserve an hour. The hosted calendar behind it can do far more, and the developer has been crossing out unwanted actions one at a time.

An allowlist is shorter. In the MCP connector, the beta Messages API feature that links Claude to remote Model Context Protocol (MCP) servers, the `mcp_toolset` in `tools` can turn everything off through `default_config` and then turn on two named tools through `configs`:

```json
{
  "type": "mcp_toolset",
  "mcp_server_name": "google-calendar-mcp",
  "default_config": {"enabled": false},
  "configs": {
    "search_events": {"enabled": true},
    "create_event": {"enabled": true}
  }
}
```

Entries in `configs` take precedence over `default_config`, so `search_events` and `create_event` are enabled while all unlisted tools remain disabled. The request also defines `google-calendar-mcp` in `mcp_servers` and carries an `mcp-client` beta header.